**When I type `/employment-legal:leave-tracker`, what is Claude actually told to do first?**

The first instruction in the skill is a handoff to an agent that shares the skill's name. In the `SKILL.md` file for `leave-tracker`, part of the Employment Counsel plugin (`employment-legal`) in Anthropic's anthropics/claude-for-legal repository, step 1 reads:

```
1. Load the `leave-tracker` agent and run the full workflow.
```

Claude is therefore told to load the `leave-tracker` agent and run that agent's whole workflow. The skill's two remaining instructions cover what to do when no leave data is available and how to report: alerts only for leaves requiring action, with clean leaves summarized in one line each.